**Security wants a justification for enabling outbound identity federation for Bedrock ZDR, plus a list of what the role needs. What do I tell them?**

Outbound identity federation lets AWS confirm to Anthropic that the AWS account is yours. Turning it on is the first command when you request zero data retention (ZDR) access on Amazon Bedrock through the AWS CLI:

```bash
aws iam enable-outbound-web-identity-federation
```

The requirements for that route are short. You need AWS CLI 2.42.0 or later, and a role in the account that can run the commands and has the `sts:GetWebIdentityToken` and `sts:TagGetWebIdentityToken` permissions. Your AWS session must also have at least one hour left, which means that the role has to allow sessions longer than an hour.